**Q: We've been giving Claude our brand guidelines as PDFs and keeping a few skill.md files around. Am I right that the Jasper plugin is pitched as an alternative to that setup?**

Yes, the Jasper plugin's listing in the Claude Marketplace draws that exact contrast. In its words: "Instead of relying on PDFs or isolated skill.md files, Jasper brings your brand, knowledge, and guardrails into Claude, so every output is on-brand and grounded in your business." Three things are said to come into Claude through the plugin, namely a company's brand, its knowledge and its guardrails. The promised result, that every output is on-brand and grounded in the business, is the listing's own claim about the plugin.